# Troubleshooting: messages around Claude Code plugin installs

Claude Code installs plugins from marketplaces, which are catalogs of plugins. Some of the messages you meet along the way are refusals, and others are informational.

**"Marketplace is registered from an untrusted source"**

A marketplace you added carries an official or community name, such as `claude-plugins-official` or `claude-community`, but its source is outside `github.com/anthropics/`. Claude Code stops loading that marketplace, along with the plugins you installed from it.

**"Plugin archive integrity check failed"**

The marketplace entry pins an `archive` source to a `sha256` digest, and the file that was downloaded has a different digest. Claude Code refuses the install. This check is unrelated to the community catalog's commit SHA pin, which selects the git commit to check out.

**`Components will be discovered at installation` or `Component summary not available for remote plugin`**

These notes appear under **Will install** in the `/plugin` details pane, where a plugin's components are normally listed. When Anthropic has no published component data for a plugin, that list shows either what the marketplace entry declares or one of the two notes. The first note is for a plugin stored inside the marketplace, and the second is for a plugin fetched from elsewhere.

**`Review what <plugin> can do`**

`claude plugin install` or `claude plugin enable` prints this heading above a list of broad permissions that the plugin gives itself, such as running any shell command without asking. Read the lines, and remove the plugin if you don't accept them. The warning needs feature-flag fetching. It also leaves out some of what a plugin can run, MCP servers among them, so you still need to review each plugin before installing it.